# Troubleshooting: usage meant for a Linked billing customer was billed to you

**Applies to:** Claude Platform Linked billing, in the Claude Platform OAuth beta, when you call Claude with a customer's own OAuth access token.

**Symptom:** A deployment holds one customer's access token, yet Anthropic bills its requests to you.

**Likely cause:** `ANTHROPIC_API_KEY` is set in the process, and the request was authenticated with that key.

**Check how the client gets its credential.** An Anthropic SDK client that received the access token when it was constructed transmits only the token, even with a key in the environment, so it is not the culprit. Other clients can put both credentials on the wire, and then the key prevails over the token. A related clue is a refusal from the Models endpoints: they can reject a request that arrives with both a key and a token.

**Check what the request carried.** A request sent with the key is billed to you when it has no `anthropic-user-profile-id` header and no `bill_to: "user_profile"`. It is also billed to you when it has the header without the `bill_to` setting. Only the two together change the outcome, which becomes either a failure or a charge to the customer that the header names.

**Fix:**

- Unset `ANTHROPIC_API_KEY` wherever a customer's access token is used.
- In SDK code, pass the access token as the client's authentication token when you build the client.
- If a key might still reach the process, guard each request. Send the `anthropic-user-profile-id` header, set `billing_policy` with `bill_to: "user_profile"`, and include the beta header `user-profiles-billing-2026-10-01`.